Halfway through building a museum audio-guide app, a coding agent's session gets cut off. The next session finds a few stray notes, jotted whenever something seemed interesting, and cannot tell which exhibits screen was finished and which was abandoned.

The Claude memory tool can act as a recovery mechanism for projects like this. It gives Claude a `/memories` directory of files that persist between sessions, with the developer's application running each file operation. Recovery depends on planning those files deliberately instead of letting them be written ad hoc as work goes on. The developer has the first session create a progress log, a feature checklist and a reference to any startup script, and has each session update the log before ending. Every new session then resumes from the state that the last one recorded.